Version 1.4.0 of `@anthropic-ai/bedrock-sdk`, Anthropic's TypeScript SDK for Amazon Bedrock, was released on 2026-12-16. Its one listed feature was support for token counting on the Bedrock client. A TypeScript project that wants the Bedrock client to count tokens therefore needs the package at version 1.4.0 or later. The release came one week after version 1.3.0, which was dated 2026-12-09.